A fleet-tracking company no longer wants Terraform to manage the S3 bucket it hosts for Claude data, though the bucket must survive. An engineer saw Terraform refuse a destroy earlier and assumes that cutting the resource blocks out of the file is safe.

It is not. The Enterprise Frontier Safeguards (EFS) bucket Terraform file marks the KMS key, the bucket, its settings and its policy like this:

```hcl
lifecycle {
  prevent_destroy = true
}
```

Terraform rejects any plan that deletes or replaces those resources, `terraform destroy` included, but only while their blocks remain in the file. Once a block is removed, the next apply destroys what it described.

To keep the resources while ending Terraform's management of them, the engineer first runs `terraform state rm` on each one.